Targeted prompt guidance is the fallback when Claude Opus 4.8 has to remain at `low` effort for latency reasons yet reasons shallowly. Effort is the parameter that trades intelligence against token spend. An example of such guidance:

```text
This task involves multistep reasoning. Think carefully through the problem before responding.
```

Where latency allows it, raising effort to `high` or `xhigh` is the preferred fix.